A neuroscientist keeps typing things like "the third cluster from the left, the smaller one" to explain which part of a plot she means. She has four such corrections for one figure made with Claude Science in Claude.

Comments let her point at the spot directly. She opens the figure and clicks the part she wants to ask about or change, or drags across an area of it, then writes a comment. Clicking a part and commenting also works in tables and notebook files.

Two buttons decide the timing. **Send** passes the comment to Claude now. **Queue** collects several comments so that they go together, which suits her four corrections. On Team and Enterprise plans, comments need **Artifacts** turned on in the organization's settings.